Seven Opus models, four Sonnet, four Mythos, three Fable and one Haiku can be tested with one prompt at each level of token spend. They are claude-opus-5-6, claude-opus-5-5, claude-opus-5, claude-opus-4-8, claude-opus-4-7, claude-opus-4-6, claude-opus-4-5-20251101, claude-sonnet-5-6, claude-sonnet-5-5, claude-sonnet-5, claude-sonnet-4-6, claude-mythos-5-2, claude-mythos-5-1, claude-mythos-5, claude-mythos-preview, claude-fable-5-2, claude-fable-5-1, claude-fable-5 and claude-haiku-5-5. Together they form Anthropic's list of 19 Claude models supported for comparing effort levels. Being on the list does not mean a model offers every level.